Internet-wide scan indexes are publicly searchable, and Anthropic's "Preparing your security program for AI-accelerated offense" suggests querying one for an organization's own IP ranges and domains. The results show what an attacker's reconnaissance sees. For cloud assets, the guidance points to native inventory tools that already exist: AWS Config, Azure Resource Graph and GCP Asset Inventory. Anthropic notes that the work is in querying them.